Anthropic's fsi-strip-profile skill (investment-banking plugin, anthropics/financial-services repository) puts a slide section's header and bullets in the same textbox and lets paragraph spacing create the gaps instead of hardcoding them. The header gets `space_after = Pt(6)` and bullets get `Pt(3)`. If content overflows, the font drops by 1pt rather than content being removed. In the skill's Python `add_section` function, the header line is `p.space_after = Pt(6)` and the bullet loop is:

```python
for bullet in bullets:
    p = tf.add_paragraph()
    p.text = bullet
    p.font.size = Pt(bullet_size)
    p.space_after = Pt(3)
```